A property-management startup has an agent that tidies maintenance tickets, and it has begun closing tickets that are still open. The developer wants one command that stops the running sessions and blocks any new ones.

On a self-hosted Claude Managed Agents server, that command is a POST to `/v1/agents/{agent_id}/pause`. With the agent's ID in the path and `ANTHROPIC_BASE_URL` set to the server, it looks like this:

```bash
curl "$ANTHROPIC_BASE_URL/v1/agents/agent_local_011CYm1BLqPXpQRk5khsSXrs/pause" \
  -sS \
  --fail-with-body \
  -X POST \
  -H "x-api-key: $ANTHROPIC_API_KEY" \
  -H "anthropic-version: 2026-10-21" \
  -H "anthropic-beta: managed-agents-2026-04-01"
```

The request has no body. It carries the server API key in `x-api-key`, the version header `2026-10-21`, and the beta header `managed-agents-2026-04-01`. The server answers with the agent and a `status` object, and the agent takes no new work until it is unpaused.